Tomás wrote a Claude Code mod, an add-on whose hooks change what a session draws, to restyle how tool calls look. After an edit, the ordinary look is back, along with a line of this form:

```text
first-mod: ui.render (ToolUse) threw while drawn: <error>; the engine drew its own
```

The line names the mod, then the render site (the place being drawn, here `ToolUse`), then the error. Claude Code hit that error in one of two places: while drawing the tree that the `ui.render` hook returned, or while drawing the site from the `props` that the hook passed to `next`. The ending `the engine drew its own` explains what Tomás sees: the site shows Claude Code's usual content.

He reads the error text, checks both his returned tree and the `props` he passes on, and fixes the value that caused it.